Elation Health described three directions it was pursuing with Claude beyond its existing Clinical Insights feature. It was exploring how Claude could help reconcile external documents and historical data to keep charts complete with less manual effort. It was investigating how Claude could help triage and route inbox messages more efficiently. And it was working to surface proactive insights across more parts of its electronic health record (EHR), so that clinicians could see relevant context without initiating a search each time.